Suppose a Claude Tag Google Cloud connection allows only `*.storage.googleapis.com` and Claude needs to call `storage.googleapis.com`. The entry doesn't cover that host, since a leftmost wildcard matches subdomains and leaves out the bare name. To add the missing host after connecting, go to the **Claude's connectors** tab, find the connection's row, and open its **Edit connection** dialog, which changes the list first entered under **Allowed Google hosts**.